**Create Workspace request body on Google Cloud (Anthropic managed)**

The Create Workspace example for Google Cloud (Anthropic managed) sends the same JSON body as the examples for the direct Claude API and for Claude Platform on AWS:

```json
{
  "name": "Workspace Name",
  "display_color": "#6C5BB9",
  "external_key_id": "ekey_01SDCCSbTxrXDpWc1phhtcfK",
  "tags": {
    "env": "prod",
    "team": "platform"
  },
  "user_profile_id": "uprof_01SDCCSbTxrXDpWc1phhtcfK"
}
```

`external_key_id` refers to a customer-managed encryption key (CMEK) configuration. Setting it requires CMEK to be enabled for the organization, and an attached key cannot be detached or replaced. On Claude Platform on AWS, the value for an AWS KMS key is the key's ARN.